**Recommended length of `SKILL.md`**

`SKILL.md` is the required instruction file of a Claude Code skill, and the recommendation is to keep it under 500 lines. Detailed reference material should move into separate files in the skill's directory, such as `reference.md` for API docs or `examples.md` for usage examples. Claude can then access that detail only when it is needed, while `SKILL.md` stays focused on the essentials.